Trust and resume is the confirmation you select to continue a chat that was imported into Claude Desktop from a zip export. It applies to Claude for Government users who moved their data to a new computer, which their organization must allow. To pick up an imported chat, send your message. The first time you do so in each imported chat, Claude asks you to confirm, and selecting Trust and resume lets the conversation continue.